A Ruby back end for a warehouse inventory assistant once kept long tool conversations short with `compaction_control: {enabled: true, context_token_threshold: 100_000}` on the tool runner. Since v1.74.0 of the Ruby SDK, that keyword has raised an `ArgumentError`, and in the Ruby SDK for Claude API version `2026-10-21` the option is gone.

The developer still wants the history condensed at 100,000 tokens. Server-side compaction, a beta in which the API summarizes the conversation with no extra client request, does the job:

```ruby
runner = client.beta.messages.tool_runner(
  # ...
  betas: ["compact-2026-01-12"],
  context_management: {
    edits: [{type: :compact_20260112, trigger: {type: :input_tokens, value: 100_000}}]
  }
)
```

These keywords sit alongside the usual runner parameters. The old `context_token_threshold` number moves to the trigger's `value`, and the smallest value allowed there is 50,000 tokens.